**Worked example: one task and the ClickUp connector's tools for Claude**

According to its Claude marketplace listing, the ClickUp connector gives AI agents like Claude secure, real-time interaction with a user's ClickUp workspace. It connects AI tools directly to tasks, docs, Chat and more, for AI-driven automation. This example follows an imagined task, "Draft the launch email," and matches each step with the listed tool whose name fits it.

1. **The task is created.** A single new task corresponds to `clickup_create_task`. Had the user wanted several tasks at once, the matching tool would be `clickup_create_bulk_tasks`.
2. **Material is added.** A brief is attached with `clickup_attach_task_file`, and a tag is applied with `clickup_add_tag_to_task`.
3. **Work begins.** Time tracking starts with `clickup_start_time_tracking`, and `clickup_get_current_time_entry` retrieves the current entry.
4. **Colleagues weigh in.** Their remarks are read through `clickup_get_task_comments`, and a new comment is written with `clickup_create_task_comment`.
5. **Work pauses.** Tracking ends with `clickup_stop_time_tracking`. A further entry can be added with `clickup_add_time_entry`.
6. **The task changes.** It is fetched with `clickup_get_task` and edited with `clickup_update_task`. An edit to multiple tasks would call for `clickup_update_bulk_tasks`.
7. **Time is reviewed.** The task's entries come from `clickup_get_task_time_entries`.

Steps 3, 5 and 7 together use all five of the connector's time-tracking tools.